A contractor finished work on a plant-identification app last month, and the lead developer wonders whether the credential issued for that job is still being used. The tracing dashboard shows no related traffic, but that proves little.

OpenTelemetry spans, the steps in a trace, can miss Claude API requests: delivery is best effort, and a caller can omit a request's spans by turning off the sampled flag in its `traceparent` header.

The Usage and Cost Analytics API fits this check because it also counts requests that have no spans, typically within 4 hours. Grouping by `api_key_id` there tracks each Developer API key's usage, which helps spot a leaked key. The developer groups by `api_key_id`, finds the contractor's key, and looks for activity after the job ended, allowing for that delay on very recent requests.